**My Claude API prompt caching never gets a hit. I have `cache_control` on the system prompt, which starts with the session time. What's going on?**

The session time is the cause. Prompt caching reuses an already-processed prefix only if that prefix is byte-identical between calls. A value like `datetime.now().isoformat()` at the top of the marked system block changes every time, so each call pays for a new cache write and never reads from the cache. Freeze the system prompt and pass the timestamp in the user turn. Claude still receives the same information. In Anthropic's Python SDK:

```python
client.messages.create(
    model=MODEL,
    max_tokens=512,
    system=[{"type": "text", "text": STABLE_PREFIX, "cache_control": {"type": "ephemeral"}}],
    messages=[{"role": "user", "content": f"[session_started={datetime.now().isoformat()}]\n{question}"}],
)
```